# Code review: TypeScript migration from the Claude Code SDK to the Claude Agent SDK

The pull request is meant to move a service to the Claude Agent SDK, the renamed Claude Code SDK, whose npm package changed from `@anthropic-ai/claude-code` to `@anthropic-ai/claude-agent-sdk`. The description says that the service should keep using Claude Code's system prompt. Three changes are requested.

**`package.json`**

```json
"@anthropic-ai/claude-code": "^0.0.42"
```

The old dependency is still listed. Replace the name and update the version range too, for example:

```json
"@anthropic-ai/claude-agent-sdk": "^0.3.0"
```

**`tools.ts`**

```typescript
import { query, tool, createSdkMcpServer } from "@anthropic-ai/claude-code";
```

This file was missed. All imports have to point at the new package, so the line should read:

```typescript
import { query, tool, createSdkMcpServer } from "@anthropic-ai/claude-agent-sdk";
```

Please search the repository for the old package string in case other files were skipped.

**`agent.ts`**

```typescript
const result = query({ prompt: "Hello" });
```

The call is unchanged from the old code, but its meaning is different under the new package. On v0.0.x, a `query()` without a system prompt option ran with Claude Code's system prompt. As of v0.1.0 it runs with a minimal one. Because this service is supposed to keep the earlier behavior, it must name Claude Code's preset (the built-in prompt selected by the value `claude_code`) in its options:

```typescript
const result = query({
  prompt: "Hello",
  options: {
    systemPrompt: { type: "preset", preset: "claude_code" }
  }
});
```

Apply the same edit to any other `query()` call that relied on the v0.0.x default.